A support lead at a software vendor pastes the address of a classic Claude project into a ticket, and a developer copies the ID from that URL into a labeling script. The response is `400`, and the body has no `details` object to explain it.

The script uses project tags, a beta feature of the Claude Admin API (header `ce-project-tags-2026-10-09`). When a `400` arrives with no error code, there are three things to check:

* The body or a query parameter is malformed.
* The request breaks the limit on tag keys in a request, or the limit on tags on a project.
* An ID lacks a prefix that the endpoint expects.

The ID in a classic project's URL is an example of the third case. The developer replaces it with the project's ID in the prefixed form that the endpoint expects.